**Q: There are tutorials, blog posts and notebooks about prompting Claude, and I can't tell which is current. Where do I begin if I'm using one of the newest models?**

Begin with the Claude docs page "Prompting best practices":

https://platform.claude.com/docs/en/build-with-claude/prompt-engineering/claude-prompting-best-practices

It is the living reference for all Claude prompting techniques, from clarity and examples to XML structuring, role prompting, thinking, and prompt chaining. It also holds model-specific tuning guidance for Claude's latest models, which fits your situation directly. It takes precedence over Anthropic's GitHub prompting tutorial too: that tutorial was written for Claude 3 models, and where the two differ you should follow "Prompting best practices".